**Q: Honestly, why bother saving an eval? I only needed one number for my Claude app, and I have it.**

An eval (a set of inputs, a way to run your app on each, and a way to grade the outputs) is only useful if you can run it again. Typical occasions are the next model, next quarter's traffic, or the next rewrite of your prompt. Each of those changes raises the question of whether the app got better or worse, and answering it takes the same inputs, runner and grader. For that reason the `/claude-api build-eval` workflow ends with a step to make the eval durable, where it asks about committing the eval to your repo. If yours truly is a one-off that you won't rerun, "Don't commit" is one of the choices.